**Why `try`/`catch` misses failing MCP tools**

Wrapping a tool call in `try`/`catch` does not detect every failure in a TypeScript Model Context Protocol (MCP) client. When the tool itself fails, this call completes normally and hands back a result:

```typescript
result = await this.mcp.callTool({
  name: toolUse.name,
  arguments: toolArgs,
});
```

An exception of type `ProtocolError` is thrown in different cases: the server rejects the call, or the result doesn't match the tool's output schema. To notice that the tool failed while running, the client has to inspect the returned object's `result.isError` field.